Scattered across three paragraphs of prose, the commands for a marina's berth-rental paperwork helper are hard to find, and nothing says what each Python program outputs. The developer wants one tidy place for Claude to look.

An Agent Skill, which combines markdown instructions for Claude with bundled scripts, can gather them under a "Utility scripts" heading. Each entry gives the script's name, a short purpose and the exact command, with the output format where it helps:

````markdown
## Utility scripts

**analyze_form.py**: Extract all form fields from PDF

```bash
python scripts/analyze_form.py input.pdf > fields.json
```

Output format:
```json
{
  "field_name": {"type": "text", "x": 100, "y": 200},
  "signature": {"type": "sig", "x": 150, "y": 500}
}
```

**validate_boxes.py**: Check for overlapping bounding boxes

```bash
python scripts/validate_boxes.py fields.json
```
````

The first script extracts every form field from a rental PDF into `fields.json`. The second takes that file and checks it for bounding boxes that overlap.